**Separating cache reads, web search, and code execution in monthly spend**

How much of a month's cost for a model came from cache reads, and how much from web search or code execution? A breakdown by model, cost type, and token type answers that. Every model gets one row each for `web_search`, `code_execution`, and `session_usage`, plus five `tokens` rows, one per token type, including `cache_read_input_tokens`. In Python, `client.beta.organization.analytics.cost.list` from the Usage and Cost Analytics API (beta) returns them, with amounts in cents.

```python
client = anthropic.Anthropic()

breakdown = client.beta.organization.analytics.cost.list(
    starting_at="2026-09-01T00:00:00Z",
    ending_at="2026-10-01T00:00:00Z",
    group_by=["model", "cost_type", "token_type"],
)

for row in breakdown:
    print(row.group.model, row.group.cost_type, row.group.token_type, row.cost.amount)
```